**From database row to cited answer: a helper function, explained**

Suppose a library catalogue search returns rows with an ID, a heading and a summary, and a Python app on the Claude Messages API (claude-opus-5) must hand them to Claude after a tool call. One helper does the conversion into `search_result` blocks, the content type Claude can cite.

```python
from anthropic.types import (
    TextBlockParam, SearchResultBlockParam, ToolResultBlockParam,
)

def reply_with_rows(messages, response, tool_use, rows):
    blocks = [
        SearchResultBlockParam(
            type="search_result",
            source=row["id"],
            title=row["heading"],
            content=[TextBlockParam(type="text", text=row["summary"])],
            citations={"enabled": True},
        )
        for row in rows
    ]
    messages.append({"role": "assistant", "content": response.content})
    messages.append({"role": "user", "content": [
        ToolResultBlockParam(type="tool_result",
                             tool_use_id=tool_use.id,
                             content=blocks)
    ]})
```

Each block fills the four mandatory fields: the strings `type`, `source` and `title`, and the `content` array. The two optional fields are objects: `citations`, set here, and `cache_control` (for instance `{"type": "ephemeral"}`), omitted here.

Hard-coding `citations={"enabled": True}` inside the comprehension settles two matters. Citations stay off unless switched on, and one request may not combine enabled and disabled results, so a shared value keeps every block consistent.

The list of blocks becomes the tool result's `content`, tied to Claude's request by `tool_use.id`. These param classes live in `anthropic.types`, as does `MessageParam` for typing the conversation.

Order matters as well. The `messages` list already starts with the reader's question; the helper adds Claude's turn and then the tool result. Passing that list to a second `client.messages.create` call yields the answer with citations.